`ask-analyst-git` ships with the Diversion plugin for Claude Code as the Git-workspace counterpart of `ask-analyst`, the component that handles conversations captured for Diversion commits. Its intended use is any request that requires reading the AI conversations captured for commits in a `.git/` repository that is continuously synced to Diversion.